**Annotated script: create a web-restricted agent and print its tool configs (Python SDK)**

This script uses Claude Managed Agents, whose beta header is `managed-agents-2026-04-01`. Domain restriction for its web tools is listed as stable on the Claude API, Claude Platform on AWS, Claude Models on Google Cloud (Anthropic managed and Google managed) and Microsoft Foundry. The code assumes `Anthropic` and `json` are imported.

```python
client = Anthropic()

search = {
    "name": "web_search",
    "allowed_domains": ["docs.example.com", "arxiv.org"],
    "user_location": {
        "type": "approximate",
        "country": "US",
        "timezone": "America/Los_Angeles",
    },
}
fetch = {
    "name": "web_fetch",
    "blocked_domains": ["ads.example.com"],
    "max_content_tokens": 50_000,
}

agent = client.beta.agents.create(
    name="Research Agent",
    model="claude-opus-5-6",
    tools=[{"type": "agent_toolset_20260401", "configs": [search, fetch]}],
)

for tool in agent.tools:
    if tool.type == "agent_toolset_20260401":
        print(json.dumps([config.to_dict() for config in tool.configs], indent=2))
```

*The `search` dict* does two jobs. Its `allowed_domains` confines `web_search` to two sites, and its `user_location` localizes results with an approximate location given as a country and a timezone.

*The `fetch` dict* also combines two settings. It puts `ads.example.com` out of reach for `web_fetch`, and it limits how much fetched page content enters the context to 50,000 tokens.

*The `create` call* places both dicts in `configs`, inside the tool whose type is `agent_toolset_20260401`. Each dict identifies its tool through `name`.

*The loop* reads the result back. It walks `agent.tools`, selects the toolset by `type`, and converts each item of `tool.configs` with `to_dict()` so that `json.dumps` can print it.